**`CLAUDE_CODE_DISABLE_1M_CONTEXT` in a Claude apps gateway policy**

`CLAUDE_CODE_DISABLE_1M_CONTEXT` removes the 1M context option from Claude Desktop's model picker when Desktop is served from the Claude apps gateway. Set it to `"1"` in the `env` block under the policy's `cli` key in `gateway.yaml`:

```yaml
managed:
  policies:
    - match: {}
      cli:
        env:
          CLAUDE_CODE_DISABLE_1M_CONTEXT: "1"
```

The gateway keeps serving any `models` entry whose `id` ends in `[1m]`, so delete such an entry as well. The effect is not limited to Desktop, because terminal sessions of the developers whom the policy matches also receive the variable.